Omar's code-review agent, built on the Claude Agent SDK, sometimes takes far longer than usual. He wants a step-by-step timeline showing whether the time goes to the model or to a tool. Counters and records are arriving at his collector, but the timeline view is empty.

OpenTelemetry traces give that view. They contain spans, which are timed units of work, for each interaction, model request, tool call, and hook. Traces are in beta and need two settings: `OTEL_TRACES_EXPORTER` and `CLAUDE_CODE_ENHANCED_TELEMETRY_BETA=1`. Metrics and log events do not need the second one, so they can flow without it.

```bash
export CLAUDE_CODE_ENABLE_TELEMETRY=1
export CLAUDE_CODE_ENHANCED_TELEMETRY_BETA=1
export OTEL_TRACES_EXPORTER=otlp
```

Hook spans further require detailed beta tracing (`ENABLE_BETA_TRACING_DETAILED=1` and `BETA_TRACING_ENDPOINT`), a pair that also changes where logs and traces go.